The `browser-use-demo` quickstart in Anthropic's `claude-quickstarts` repository is started with Docker Compose. The basic command is:

```bash
docker-compose up --build
```

For development there is a variant that adds the `--watch` flag. It turns on file watching, so changes are synced automatically:

```bash
docker-compose up --build --watch
```

Either command launches the containerized demo in which Claude automates a browser with Playwright.